# Design note: writing a client for the hosted Claude Agent SDK server

This note is for anyone calling the FastAPI server from the Claude Cookbook notebook "Hosting your agent", which exposes a Python Claude Agent SDK research agent through the same HTTP interface on Docker, Modal and Kubernetes.

**Request.** A client picks a session ID, puts it in the path and POSTs a JSON object containing `prompt`:

```bash
curl -N -s -X POST http://localhost:8000/sessions/demo-1/messages \
  -H 'Content-Type: application/json' \
  -d '{"prompt":"Tell me more about the second one."}'
```

**Conversation state.** The client's only duty is to remember that ID. Later prompts go to the identical `/sessions/{session_id}/messages` path, and the server resumes the session so that earlier turns are available to the agent.

**Reading the stream.** Parse the JSON on the `data:` line of each `event: message`. Expect a system `init` message first, assistant messages next and a result message last. Stop reading at `event: done`, and do not parse its `data:` line as JSON, since it is empty.

**Rendering assistant output.** An object with `"type": "AssistantMessage"` is not always prose. Its `content` list may hold a thinking block, a tool call (with `id`, `name` such as `WebSearch`, and `input`) or a text block, so inspect each block before displaying it. The object also gives `model`, `parent_tool_use_id`, `error` and `usage`, where token counts such as `input_tokens`, `output_tokens`, `cache_creation_input_tokens` and `cache_read_input_tokens` are found.

**Access control.** The server checks that a session ID is well formed but never checks who is calling. It has no auth by design, because that job is assigned to a gateway between callers and the agent container.